**What exactly sets off the "boss urgent" listener in the email-agent demo? Any email from the boss?**

Two conditions must both hold. The TypeScript listener `boss-urgent-watcher.ts` in the email-agent demo (anthropics/claude-agent-sdk-demos) has id `boss_urgent_watcher` and runs on `email_received`, the event for newly arrived mail. First, `email.from` must include "boss@company.com". Second, the lowercased subject must contain "urgent", "asap", "important" or "critical". If either check fails, the handler returns without acting, so a routine note from the boss is ignored.

A matching email gets two actions through the `ListenerContext` passed to the handler:

```typescript
await context.notify(`🚨 Urgent email from boss: "${email.subject}"`, {
  priority: "high"
});

await context.starEmail(email.messageId);
```

The user sees a high-priority notification quoting the subject, and the message is starred for later.